**When Anthropic sees full GitHub requests and responses**

Anthropic receives the body, query string, cookies, and headers of certain GitHub requests from Claude Code sessions, less any headers removed by the proxy, and it also receives what GitHub sends back. This happens in sessions using Anthropic-managed git, where the self-hosted Agent Proxy in your network sends the traffic to Anthropic first and GitHub second. The name for this is relayed GitHub traffic.